Claude for M365 provides in-document editing across Word, Excel, PowerPoint, and Outlook. Anthropic's on-demand webinar "Cowork Workshop: Foundations" covers it as a way to use Cowork wherever work lives, Cowork being the mode of Claude for delegating real, multi-step work beyond chat. The same part of the webinar presents Claude in Chrome for web apps and dashboards.